**Can devs steer a local Claude Code session from their phone?**

*One of my developers wants to control Claude Code on her laptop from her phone. It runs locally, so I figure the cloud permission is irrelevant?*

The cloud permission is required, even for a local session. In Claude Enterprise custom roles, the capability she wants is Claude Code remote control. It lets members control Claude Code sessions running on their own computer from claude.ai/code or Claude Mobile. Remote control depends on Claude Code cloud sessions, the capability for running sessions in the cloud, and is unavailable when that is off. If her role is set to "Custom," make sure her custom roles grant both.